Owners of a boat maintenance app can request a plain-language rewrite of an entire engine manual. The developer set Claude Fable 5.1 to `max` effort, hoping for the best result. Users now wait a long time before any text appears, and output token counts far exceed what the finished manual explains.

At the `xhigh` effort level, and especially at `max`, Claude Fable 5.1 can think for longer before it begins its reply. When one request asks for a long deliverable, such as a full rewrite of a long document, the model might draft much of it in its thinking and then write it a second time as the reply. The result is a longer wait and more output tokens.

The simplest response is to run such requests at `high`, the recommended starting point, and use `xhigh` or `max` only where a quality gain has been measured.